**Q: Which piece actually hands my agents a token for an MCP server? Our deployment of Claude Managed Agents is self-hosted, and I can't tell whether it mints access tokens itself.**

It doesn't mint the access token. A self-hosted Claude Managed Agents deployment signs a workload authorization grant and trades that grant at an OAuth authorization server, which returns the access token used to call the MCP server. Two parties therefore have setup work. The authorization server's administrator configures it to trust the deployment and to check each grant. The MCP server's owner publishes metadata that names the authorization server and verifies every token before acting on a request. Finishing only one side isn't enough to accept grants.